**Q: When I return a tool result in MCP sampling, I generate a fresh ID for it. That's fine, right?**

No, the ID has to come from the tool call. In Model Context Protocol (MCP) sampling, each `ToolUseContent` block (the assistant's request to call a tool) has an `id`, a unique identifier used to match tool results to their tool uses. The `toolUseId` of your `ToolResultContent` MUST match the ID from a previous `ToolUseContent`:

```json
{ "type": "tool_use", "id": "call_abc123", "name": "get_weather", "input": { "city": "Paris" } }
```

```json
{ "type": "tool_result", "toolUseId": "call_abc123", "content": [{ "type": "text", "text": "Weather in Paris: 18°C, partly cloudy" }] }
```

The field names differ: `id` on the call, `toolUseId` on the result. Both types are deprecated as of protocol version 2026-07-28 (SEP-2577) and remain specified for at least twelve months.